One banner layout, dozens of headlines, dozens of descriptions: a graphic designer at a fitness studio chain has to produce every version by duplicating the design and pasting in new text. His afternoon disappears into repetition.

Anthropic's Growth Marketing team built a tool for this task, according to the July 24, 2025 article "How Anthropic teams use Claude Code", which covers how employees use the agentic coding tool Claude Code. The team developed a plugin for Figma, the design application. The plugin identified frames, the containers that hold a design, and programmatically generated up to 100 ad variations by swapping headlines and descriptions.

Anthropic reported that this reduced hours of copy-pasting to half a second per batch of ads.